Ravi's build pipeline turned green even though he had zipped the wrong folder, one holding slide decks and no plugins at all. His script treats any successful HTTP response from the check as a pass.

The script calls Validate Plugin Marketplace Archive (`POST /v1/organizations/plugin_marketplaces/validate_archive`), the Plugins API endpoint that tests whether a zipped plugin marketplace would synchronize into claude.ai. An archive that cannot be read as a marketplace is reported, not refused: the response is a validation report with `valid: false`. Ravi's pipeline should therefore parse the JSON body and fail when `valid` is false, printing `manifest_error`, the field that is set when nothing could be validated. Malformed uploads are a different case: an extra form field is a 400, and an archive over 32 MB is a 413.

The Plugins API is limited to Claude Enterprise organizations; Claude Platform (Claude Console) organizations and organizations with HIPAA readiness enabled are excluded.